**Q: Zoom Video SDK, Windows. I only need to copy sdk.dll next to my build output, right?**

No. In the project layout that the Zoom plugin's build errors guide (anthropics/knowledge-work-plugins) expects for the Zoom Video SDK for Windows, `SDK/bin/` holds `sdk.dll` along with many other DLLs, and the guide says to copy all of them to the output directory. When the SDK DLLs are missing there, the symptom it lists is "The code execution cannot proceed because sdk.dll was not found."

You can copy everything from `SDK\bin\` by hand, or add a Visual Studio Post-Build Event, a command that runs after the build:

```cmd
xcopy /Y /D "$(SolutionDir)SDK\bin\*.*" "$(OutDir)"
```